Beatriz, a technical writer, was told that she can get her own remote workspace from inside Claude Desktop without opening a terminal. She can't find the button.

Her administrator added an `sshHostCommands` entry, a setting that lets users create a remote machine with the organization's command-line tool. The item's label comes from the entry's name. For an entry named `Dev box`, she looks for **Create Dev box** in the environment selector, under **SSH** or **Other machines**. Selecting it runs the command on her computer, saves an SSH connection to the printed host, and connects.

Two conditions can explain a missing item. It doesn't appear while local sessions are off, which administrators control with the `disableDesktopLocalSessions` managed settings key. It also needs the version and account that the settings reference lists. Desktop won't stop or delete the machine, so it runs, possibly at a cost, until deleted with the tool.